**`/model` and retired models**

`/model` in Claude Code was changed in version 2.1.336, released December 3, 2026, to leave out retired models.

```
/model
```

The change came with one exception. If the model currently in use is a retired one, `/model` still includes it. All other retired models were dropped from what the command shows.